A DevOps engineer runs Claude Code with AWS credentials. It hangs for a while and then reports a timeout, so he opens the troubleshooting entries for connectivity and finds nothing matching his error.

He is looking in the wrong category. The Claude Code error reference files these AWS timeout messages under Authentication, not Network:

```
AWS default-chain credential resolve timed out
Timed out after 60s waiting for AWS
A request to AWS timed out. Check your network and proxy settings, then try again.
```

The third message is the easiest to misplace, since it advises checking network and proxy settings before trying again. It is still classified as an authentication error, as are the 60-second wait and the timeout while resolving credentials from the AWS default chain. He searches the Authentication entries for the exact wording Claude Code printed.